**Q: I've got joining working. What's the teardown sequence for the Zoom Video SDK on Windows when my program exits?**

The Session Join Pattern example in the Zoom plugin, from Anthropic's knowledge-work-plugins repository, tears down in four steps inside a `Cleanup()` function. If the program is still in a session, tracked by the global flag `g_inSession`, it calls `leaveSession(false)`. After that it calls `cleanup()` on the SDK object, then `DestroyZoomVideoSDKObj()`, and last it sets the SDK pointer `g_sdk` to null. The whole sequence runs only when that pointer is non-null.

```cpp
void Cleanup() {
    if (g_sdk) {
        if (g_inSession) {
            g_sdk->leaveSession(false);
        }
        g_sdk->cleanup();
        DestroyZoomVideoSDKObj();
        g_sdk = nullptr;
    }
}
```